Claude Mythos 5 carries the description "most capable model for cybersecurity and biology research." That summary from Anthropic names two fields, and it comes with a condition attached: verification is required. An organization must be verified through Anthropic's verification programs before it can call the model, whose ID on the Claude API is `claude-mythos-5`.